Disclosing AI involvement upfront is one of Anthropic's rules for vulnerability reports in "Preparing your security program for AI-accelerated offense." If an AI model found the bug or drafted the report, the reporter should say so in the first line. Anthropic's reasoning is: "Maintainers will find out anyway; concealing it costs more credibility than disclosing it."